**I keep pasting the same sign-in code into Claude Science and it says the code wasn't recognized. Once it said `PKCE state missing or expired`. Should I keep retrying?**

Stop reusing that code; the two messages need different fixes in the Claude Science desktop app (now closed, with Claude Science in Claude).

If it says that the code wasn't recognized or was issued for an earlier sign-in attempt, select **Open on web** again, approve access, and paste the whole new code.

If it says `PKCE state missing or expired`, select **Back** and repeat the sign-in steps. For code sign-in, available in a browser tab or the Windows app, select **Paste code instead**, then **Open on web**, approve access, copy the whole code and paste it in.